**Q: After an upload to the Claude Files API, can I read the size and content type from the response, or is it only an ID?**

You get a full file object, with size in `size_bytes` and content type in `mime_type`:

```json
{
  "id": "file_011CNha8iCJcU1wXNR6q4V8w",
  "type": "file",
  "filename": "document.pdf",
  "mime_type": "application/pdf",
  "size_bytes": 1024000,
  "created_at": "2025-01-01T00:00:00Z",
  "downloadable": false,
  "expires_at": null
}
```

The `id` is the value that you later pass as `file_id`, and `type` is `"file"`. The `filename` and `created_at` fields give the name and creation time. Expect `downloadable` to be `false` on your own uploads, since only files created by skills or the code execution tool can be downloaded. Let your parser accept `null` for `expires_at`.